A new hire at a web agency gets a Linux workstation and tries to install the team's AI coding tool globally. The install stops with permission errors.

When `npm install -g` fails this way on Linux, the troubleshooting guide in Anthropic's anthropics/claude-code-monitoring-guide repository fixes it by creating a user-writable npm prefix: a directory in his home folder that npm uses for global packages. He saves the list of existing global packages, creates the directory, points npm at it, adds its `bin` folder to PATH and installs Claude Code:

```bash
# Save existing global packages
npm list -g --depth=0 > ~/npm-global-packages.txt

# Create user directory for npm
mkdir -p ~/.npm-global
npm config set prefix ~/.npm-global

# Add to PATH (use ~/.zshrc for zsh)
echo 'export PATH=~/.npm-global/bin:$PATH' >> ~/.bashrc
source ~/.bashrc

# Install Claude Code
npm install -g @anthropic-ai/claude-code
```

If his shell were zsh, he would use `~/.zshrc` in place of `~/.bashrc`.